Latecomers to Sofia's virtual town-hall app see empty boxes for people who were already on camera, though anyone who turns a camera on afterward appears fine. The Zoom plugin's video-rendering guide for the Zoom Video SDK for Web explains why. Listening to `peer-video-state-change` is required for remote video, but an app joining mid-session receives no such events for participants whose video was on before it arrived. It must render them manually. The guide waits 500 ms for the participant list to populate, then loops:

```javascript
const participants = client.getAllUser();
const currentUserId = client.getCurrentUserInfo().userId;

for (const participant of participants) {
  if (participant.userId === currentUserId) continue;
  if (participant.bVideoOn) {
    const element = await stream.attachVideo(
      participant.userId,
      VideoQuality.Video_360P
    );
  }
}
```

Each element is then appended to that participant's container.